**Quick check: everything in the Claude Data GA release shipped as generally available, correct?**

Not quite. When Claude Data, formerly called Claude Dashboards, reached general availability, Anthropic listed six additions: data stories, certified queries, live sharing, design systems, caching, and tracked changes. Two of the six, certified queries and live sharing, were released in beta. Certified queries let a data team mark the queries everyone should use. Live sharing lets colleagues see up-to-date numbers when they open a shared dashboard. The beta label in Anthropic's announcement was attached only to those two features.